**How do I get a skill that isn't in my Claude list yet, and can I tweak its instructions afterward?**

Browse the skills directory at claude.ai/customize/skills and select **Add** on the one you want. Install only from sources you trust, since the main risks of skills are prompt injection and data exfiltration.

You can't edit it in place. A skill installed from the directory is view-only, meaning you can use it but not change its contents. There's a workaround when the skill's menu shows **Download**: download a copy, modify it, and upload the result as your own skill.